A `*` entry set to `blocked` in a Connector's `tool_policies` always coincides with one value elsewhere in the record: `enabled` is false. Without such an entry, `enabled` is true. Both fields belong to the `BetaConnector` object, which describes a remote MCP server added by an organization and is returned by Get Connector in the Claude API's Connectors API. The Connectors API is a beta limited to Claude Enterprise, and it excludes organizations with HIPAA readiness enabled and Claude Platform (Claude Console) organizations.